# Decision guide: three ways to try Inference hooks rules on live traffic

Before new rules on an AI security server start refusing real work, a Claude Enterprise Owner can limit their effect. Inference hooks, which hold prompts, tool calls and (in beta) files for that server's allow or deny verdict, support three approaches. All need **Enforce verdicts** on, because the server is never contacted while it is off.

**Use Shadow mode when nothing needs blocking yet.** Set **Mode** to **Shadow mode** first, and only then turn on **Enforce verdicts**. The server returns verdicts on live traffic, and a deny blocks no one. Shadow mode can't be limited to files, so it suspends blocking for prompts and tool calls as well. Note the current **Mode** beforehand so it can be restored.

**Use log-and-allow when prompt enforcement must continue during a file trial.** Keep the current **Mode**. Have the server answer `allow` to every file frame (the verdict request for a file) and record the verdict that it would have given. The cost is shared risk: failed file frames count toward the circuit breaker, and if the breaker trips, prompt checks stop too. Return the real verdicts once the records look right.

**Use a rollout percentage when the server is still being brought up.** **Requests inspected (%)**, under **Rollout**, runs from 0 (inspection off) to 100 (everything inspected). A request rolls once for its whole conversation turn, so some turns of one conversation may be inspected and others not. Unsampled requests and files go through uninspected, even with **Block the request** as the failure handling.

| Goal | Approach |
| --- | --- |
| See verdicts, block nobody | Shadow mode |
| Trial file rules, keep blocking prompts | Log-and-allow |
| Inspect part of the traffic | Rollout percentage |